**Q: How should I set up my 10x and Smart-seq2 files before training for cross-system integration?**

The data preparation step of the sysVI workflow, in the scvi-tools skill of Anthropic's bio-research plugin, starts by loading each dataset and tagging it with its system, meaning the technology it came from. It then calls for batch labels within each system, such as the different samples inside each technology; the example marks this with a comment and shows no code for it. The datasets are concatenated, and the raw counts are copied into a layer named `counts`, which later steps read.

```python
import scanpy as sc

adata1 = sc.read_h5ad("10x_data.h5ad")
adata2 = sc.read_h5ad("smartseq_data.h5ad")

adata1.obs["system"] = "10x"
adata2.obs["system"] = "Smart-seq2"

# Add batch labels (within system)

adata = sc.concat([adata1, adata2])
adata.layers["counts"] = adata.X.copy()
```